Hundreds of hourly entries scroll past when a ferry operator's developer looks for the few times the timetable-checking agent never started. Her Python script downloads the whole history and sifts through it afterward.

The Deployments API in Claude Managed Agents (beta) can do the filtering. Each trigger attempt of a scheduled deployment, which starts agent sessions on a cron schedule, is stored as a deployment run. Passing `has_error=True` to the list call returns only the failed ones:

```python
for run in client.beta.deployment_runs.list(
    deployment_id=deployment.id,
    has_error=True,
):
    print(run.created_at, run.error.type, run.error.message)
```

Every line shows when the run was created, the kind of failure and its message. Leaving out `has_error` lists all runs of the deployment. In that full listing, printing `run.session_id or run.error.type` gives one outcome per run: the session ID for a success, the error type for a failure.